Suppose a Cloud Run service needs to call the Claude API, and the identity it has is its attached Google service account. The service can obtain an identity token signed by Google and exchange it for a Claude API access token that is short-lived. For the exchange to work, Anthropic must have the Google issuer registered and a binding from that Google service account to an Anthropic service account. This arrangement is Workload Identity Federation (WIF) with Google Cloud. It is unnecessary for Claude Models on Google Cloud (Anthropic managed), which uses Google Cloud credentials.